**Q: Claude says it built my Excel model with a skill, but all I print is text. How do I get the file onto my disk?**

Pull the file IDs from the response and download them. The Claude Cookbook notebook "Building custom Skills for Claude" (October 15, 2025) does this in Python with helpers from its own `file_utils` module, which is imported separately from the `anthropic` package:

```python
from file_utils import download_all_files, extract_file_ids, print_download_summary

file_ids = extract_file_ids(response)
if file_ids:
    results = download_all_files(
        client, response, output_dir=str(OUTPUT_DIR), prefix="dcf_model_"
    )
    print_download_summary(results)
```

Here `response` is the result of `client.beta.messages.create(...)`, and `OUTPUT_DIR` is the notebook's `outputs` folder. The `if` check means the download and summary run only when the response actually contains file IDs.